**Q: If our whole organization is deleted, does the record of who attested to Security posture controls vanish with it?**

Not necessarily. Anthropic deletes an attestation's fields and comment along with the organization, but the Activity Feed can hold its own, separate record of who attested, and deleting the organization does not delete it. That record also outlasts three smaller events: clearing the attestation, replacing it by attesting again, and deleting the account of the person who attested. It has one firm limit on content. The comment, which is the written answer saved with an attestation on the Security posture page in claude.ai, is never part of the Activity Feed record.